**We call Claude through several clouds. How many of them give us client-side spans for Messages API requests?**

*Our team is building one observability dashboard, and I need to know whether any provider will be a blind spot.*

Seven platforms support OpenTelemetry tracing of the Messages API through the Anthropic SDK:

1. Claude API
2. Claude Platform on AWS
3. Claude Models on Google Cloud (Anthropic managed)
4. Amazon Bedrock
5. Amazon Bedrock (bedrock-runtime)
6. Claude Models on Google Cloud (Google managed)
7. Microsoft Foundry

The feature is stable on each and works with all models. The SDK emits a span inside your application for every request it sends, and your own OpenTelemetry exporter ships those spans to your observability platform. Managed Agents has narrower coverage: only the first three platforms above list it.